**Q: Files.com connector for Claude: files only, no user or group administration. Correct?**

That's mistaken. The Files.com MCP connector in the Claude marketplace lists tools for users, groups and permissions as well as for files. For users, it has `Create_User`, `Find_User` and `Delete_User`. Groups get the same three verbs through `Create_Group`, `Find_Group` and `Delete_Group`. Permissions are handled by two listed tools, `Create_Permission` and `Delete_Permission`. That makes eight tools in this area, next to file tools such as `Copy_File` and `Find_File`. The connector as a whole uses the existing Files.com permissions and access controls of the account that you connect to Claude.